**Where requests to a connected service come from, and over which protocols**

A network team reviewing traffic to an internal API may ask which addresses Claude calls from and what protocols to expect. For an organization running Claude Tag in an Anthropic-hosted environment, the calls arrive over HTTP or HTTPS and nothing else, and they originate from outbound IP addresses that Anthropic publishes. The team can find those addresses on Anthropic's list of outbound IP addresses.